The README of "Gate, expense approver", an example in Anthropic's Claude Managed Agents cookbooks, describes what a healthy run looks like. In the example, an agent classifies twelve sample receipts against an expense policy. The README says: "A healthy run produces a mix of `approve`, `reject`, and `escalated` decisions, never all of one lane." A lane here means one kind of decision, so the expected result spreads the receipts across different outcomes.